**When an automatic check never starts**

An environmental analyst sets up a scheduled task for recurring air-quality summaries. He has turned on the option that makes Claude recheck its analyses, but no check appears for these runs, nor in one ordinary chat from last week.

Auto-review in Claude Science, which has Claude check its work after an analysis in which it ran code, is limited to certain places. It works on a computer, either at claude.ai or in the Claude desktop app. It doesn't run in Cowork or in scheduled tasks, which explains the unchecked summaries, and some chats don't support it.

If a review doesn't start, he has two options. He can select **Review** in the chat's activity panel, or he can ask Claude to check its work.